**I'm new to managing a team, and the only colleague who knows one of our workflows just told me she's leaving. Is the what-if-the-steward-built-this skill meant for that kind of situation?**

It is. The skill `what-if-the-steward-built-this` comes with the plugin What If the Steward Built This, made by Lex from SigmaStudioz and listed in the Claude marketplace. Its description says to load it when the only person who knows a workflow is leaving, which matches your case. More broadly, the description says: "Use for succession or vendor access decisions that could leave a team unable to run a critical process itself." So it applies to two kinds of decision, succession and vendor access, on the condition that the team's ability to run a critical process on its own is at risk.